**`Converse` on Amazon Bedrock: carrying a user profile ID**

`Converse` is one of the Amazon Bedrock calls that can attribute a Claude request to an end customer. It takes the customer's user profile ID as `user_profile_id`, nested in the request body's `additionalModelRequestFields` object:

```json
{
  "additionalModelRequestFields": {
    "user_profile_id": "uprof_011CZkZCu8hGbp5mYRQgUmz9"
  }
}
```

The fragment shows only the attribution part of the body. `InvokeModel` uses the same field name in a different position, at the top level of the body. Leave the field out for Claude Opus 4.1 and for batch inference jobs.